A postdoc named Tomás has to tell his supervisor how much time a training course will take out of his schedule, and whether he will get a credential to list afterwards. He is looking at AI Fluency for Scientists, the beta course on Claude Academy.

The numbers are fixed: the course has 40 lessons and takes about 3 hours in total. It does not award a completion badge. If Tomás needs a badge to show that he finished, this course won't supply one. What it gives him instead is practical output, including a workspace where Claude already knows his research, a weekly paper-finding agent and a five-task benchmark. He can report three hours, spread over 40 short lessons, with no badge at the end.